**Q: I picked our bucket when I created the EFS workspace, so data goes there from the first request. Can I cut production over right away?**

Hold off until you've confirmed that the bucket change took effect. Selecting the bucket for an Enterprise Frontier Safeguards (EFS) workspace on Claude Platform doesn't guarantee that it's in use immediately. Until the change has taken effect, Sealed Safety Data might go to Anthropic-managed storage, meaning storage that Anthropic runs, when you expected it in your own bucket. The order is to create the workspace, confirm the bucket change, and only then send real traffic to it.